Live Claude Code numbers can replace fixed values in a report prompt when a script pulls them from Prometheus first. The pattern in the Claude Code ROI guide has three stages: `curl -s` queries Prometheus on `localhost:9090`, a `jq -r` filter takes out the value or yields 0 as a fallback, and the resulting shell variables go into the prompt given to `claude -p`. The guide names this example script `fetch-claude-metrics.sh`.

```bash
INPUT_TOKENS=$(curl -s "http://localhost:9090/api/v1/query?query=sum(claude_code_token_usage_tokens_total{type=\"input\"})" | jq -r '.data.result[0].value[1] // "0"')
```